**Q: I assumed I'd call `startCloudRecording()` directly on my Zoom Video SDK `client` object in the browser. Is that how it works?**

That assumption is mistaken. In the Zoom Video SDK for Web, the cloud recording methods are called on a separate object, the recording client. You obtain it from `client` after joining the session, as shown in the cloud recording guide of the Zoom plugin in Anthropic's knowledge-work-plugins repository:

```javascript
// Get recording client after joining session
const recordingClient = client.getRecordingClient();
```

Methods such as `startCloudRecording()`, `stopCloudRecording()` and `getCloudRecordingStatus()` are then called on `recordingClient`. The guide still uses `client` itself to subscribe to recording events with `client.on(...)`.